**Q: The scroll action in Claude's computer toolset has a `text` field. That types something into the page while scrolling, right?**

No, nothing gets typed. In the Claude Messages API, the `text` field of `ComputerScrollInput` names a key combination to hold down while the `scroll` action runs. The examples given for it are `"ctrl"`, `"shift"` and `"ctrl+shift"`. The field is optional and may be null.

This input scrolls up two wheel clicks with the Control key held:

```json
{
  "scroll_amount": 2,
  "scroll_direction": "up",
  "text": "ctrl"
}
```

The confusion is understandable, because the separate `type` action also has a field called `text`, and that one is the string typed on the keyboard.